**Raw audio in the Zoom Video SDK for Windows**

Anthropic's knowledge-work-plugins repository on GitHub holds a partner-built Zoom plugin at `partner-built/zoom-plugin`. Among the Windows examples in its video-sdk skill is one titled "Raw Audio Capture", which supplies C++ code for capturing raw PCM audio from Zoom Video SDK sessions. PCM is uncompressed audio. For an official sample, the example points to `VSDK_getRawAudio` in the zoom/videosdk-windows-rawdata-sample repository on GitHub.

The example describes two capture modes offered by the SDK. In mixed audio, every participant is combined into a single stream. In per-user audio, each participant gets a separate stream.

An application receives either kind through callbacks on the delegate interface `IZoomVideoSDKDelegate`, which it overrides in its own class. Each callback is handed an `AudioRawData` pointer, the object that carries the audio buffer:

```cpp
void onMixedAudioRawDataReceived(AudioRawData* data) override;
void onOneWayAudioRawDataReceived(AudioRawData* data,
                                   IZoomVideoSDKUser* user) override;
void onSharedAudioRawDataReceived(AudioRawData* data) override;
```

The first callback corresponds to mixed mode and delivers the combined audio of all participants. The second corresponds to per-user mode, and its extra `IZoomVideoSDKUser*` argument identifies the specific user whose audio has arrived; the example notes that this callback requires special setup. The third callback stands apart from the two modes. It delivers shared audio, meaning the sound from a screen share that includes audio, and an application can handle that audio separately if it needs to.